Getting a copy of what an agent wrote starts with a choice of access point. For a self-hosted Claude Managed Agents session, an operator can pull files from the live container or pod, or attach the session's `/workspace` volume as a read-only mount and read them there. Whichever path is taken, the copy must leave symbolic links unfollowed, which rules out tools that resolve them. A tool that meets the requirement is `tar`.